Updating a customer-facing feature without endangering core transaction processing becomes possible when each system component scales and deploys on its own. The same independence lets development teams work autonomously and drop the coordination overhead that comes with a monolith. Getting there means leaving monolithic, on-prem structures for microservices and cloud-native patterns. Anthropic's Code Modernization Playbook makes this argument and calls the change architecture transformation.